Claude Enterprise offers admins several tools for tracking and reporting spend. Anthropic lists six: the analytics dashboard, Analytics Chat (which answers cost questions in natural language), the option of letting members see their own spend, the spend report CSV export, the Analytics API for usage and cost data, and the Compliance API for audit logs. All six are covered in Anthropic's webinar "Controlling Cost and Maximizing Value: Guidance for Enterprise Admins".